**OBF token enforcement timeline for the Zoom Meeting SDK for Web**

The OBF token timeline in the Zoom plugin's Meeting SDK Web error reference, part of Anthropic's knowledge-work-plugins repository, has two dates. An OBF token is an App Privilege Token used to authorize joins. From February 7, 2026, an OBF token that an app provides must be valid, meaning neither expired nor malformed. From March 2, 2026, an app cannot join external meetings unless it has a valid OBF token or a valid ZAK token, the token obtained for a Zoom user.